**Q: So our product team just dumped their whole roadmap on me, and half of it is AI ideas. Can the claude-for-legal triage skill handle a pile like that, or do I feed them in one by one?**

You can hand them over together. The use-case-triage skill in the ai-governance-legal plugin supports batch triage for several use cases at once, such as a list, a backlog or a product roadmap. It tells Claude to run through each one and output a summary table first, with columns for number, use case, classification, and key condition or blocker:

```
| # | Use case | Classification | Key condition / blocker |
```

After the table, Claude expands every row that isn't a clean approval, meaning each conditional or not-approved entry.